Work reaches a support engineering manager from several places at once: customer tickets, bug reports on the repository, error alerts and the team's task tracker. She wonders whether one agent could take requests from all of them.

At Ramp, the internal background agent Inspect takes that range of work, according to CTO Rahul Sengottuvelu. In Anthropic's "Office Hours with Boris Cherny" interview, he said Ramp employees can ask Inspect to solve a support ticket, fix a GitHub issue, or look at a Sentry error, a Linear ticket or a Zendesk ticket, "whatever it may be." He introduced this by describing Inspect as "basically a digital coworker," and said Ramp has tried to give it all the tools that one of its product engineers or designers would have, among them GitHub, Linear, Slack, Datadog and Sentry.